The Coralogix plugin for Claude has three tools for logs, traces and schemas: `get_logs_v1`, `get_traces_v1` and `get_schemas_v1`. It has another three for metrics, each named with a double underscore after the word "metrics": `metrics__list_v1`, `metrics__metric_details_v1` and `metrics__range_query_v1`. All six appear on the plugin's Claude marketplace listing, which says the plugin lets Claude work with a team's logs, metrics and traces.